A timestamp written as `"2024-10-30T23:58:27.427722Z"` appears twice in the Claude API's sample of a retrieved RBAC (role-based access control) Group, once under `created_at` and once under `updated_at`. The sample group is called `"Engineering"`, which is the value of `name`, and it has `"direct"` in the `source_type` field. These values come from the example 200 response of Get RBAC Group, a beta organization endpoint restricted to Claude Enterprise organizations.